Jonas, a site reliability engineer at a game studio, is paged because the script that checks his Claude organization's security settings got a server error. The script retried at once in a tight loop.

The Compliance API's security posture endpoint, `GET /v1/compliance/organizations/{organization_id}/security_posture`, evaluates controls at the time of the request, and that evaluation can fail in two ways. A 503 with the `error_code` `posture_evaluation_failed` in `error.details` means that the evaluation could not be completed. The script should wait for the time given in the `Retry-After` header before it tries again. A 504 means that the evaluation did not finish in time, and the request can be tried again.

The 503 is the only error from this endpoint that has an `error_code`, so Jonas handles the 400, 404, 429 and 504 cases by HTTP status.